A pharmacy benefits company has used the earlier HIPAA configuration for Claude Code (local mode) and Cowork (local mode) for some time, and it now plans to move to the unified HIPAA configuration on Claude Enterprise. An analyst asks the IT lead, Renaud, whether the switch will wipe the Cowork tasks on her laptop.

Renaud can tell her that it won't. Moving from the earlier (local mode) configuration doesn't delete local work. "(local mode)" here means sessions that run locally and not in the cloud.

He should add one caution. The cleanup that already runs on members' computers continues after the move. Under the HIPAA configuration, computers can permanently delete Cowork (local mode) tasks that have been inactive for 30 days, or for the cleanup period that the administrator set. The analyst's long-untouched tasks remain subject to that cleanup after the move.